Something has gone wrong in a production service built on the Claude API, and the team needs assistance with the issue itself, not news about features. The release notes serve the second purpose, since they cover updates to beta features, the experimental ones switched on with the `anthropic-beta` header. For help with the production issue, the team should contact support at https://support.claude.com/.